`anthropic-version` and `x-api-key` are the two headers listed for the Download artifact content endpoint (`GET /v1/compliance/apps/artifacts/{artifact_version_id}/content`) in the Claude API's Compliance API. Both take string values, but they differ in status. The `x-api-key` header is marked optional, while `anthropic-version` carries no optional marking. Anthropic's example request sets the version header as follows:

```
anthropic-version: 2026-10-21
```